**Why might a request with `cache_control` cost more than one without?**

*I expected prompt caching on the Claude API to only ever lower the bill, but the call that filled the cache looks pricier.*

Storing tokens carries a premium. Tokens written to the prompt cache cost about 1.25x the price of uncached input, so a request that writes a long prefix pays more for those tokens than it would have without caching. The TypeScript SDK response tells you how many were written:

```typescript
console.log(response.usage.cache_creation_input_tokens);
```

The saving comes on later requests that repeat the identical prefix. Their cached tokens show up in `response.usage.cache_read_input_tokens` and are billed at a lower price, which differs by model.